**Questions and answers about the Gen Sage plugin**

*Which plugin in the Claude marketplace describes itself as providing Agent Detection & Response?*
Gen Sage does. Its listing says that it offers Agent Detection & Response for AI agents.

*What does ADR mean in connection with Gen Sage?*
ADR is the abbreviation that the Gen Sage listing gives for Agent Detection & Response.

*What kind of system is Gen Sage's ADR meant for?*
According to the listing, it is meant for AI agents. The same focus shows in the short phrase that opens the description, "Safety for Agents".

*Does Gen Sage carry any label in the marketplace?*
Yes. The plugin is marked "Anthropic verified" on its page in the Claude marketplace.

*Where is the listing?*
The address is claude.com/marketplace/plugins/gen-sage. The path places Gen Sage among the marketplace's plugins, under the name `gen-sage`.

*How does the full description read?*
Under the name Gen Sage, the listing reads: "Safety for Agents - Agent Detection & Response (ADR) for AI agents".